A junior lawyer at a shipping company sometimes finds contract terms he is not allowed to approve alone. He wants his AI review tool to know whose desk those go to.

The cold-start-interview skill, which sets up the ai-governance-legal plugin in Anthropic's claude-for-legal repository, tells Claude to ask him directly: when a review finds something that needs someone more senior to sign off, who does that go to? The question lists four triggers: a vendor AI agreement with training-on-data or liability issues, an AI use case that doesn't fit the company's registry (its record of approved, conditional and never-allowed uses), a regulatory gap that needs a decision, or a call above the user's authority.

He can answer with a name, with a role such as the GC, the Chief Privacy Officer or his boss, or with "I decide myself." The plugin uses the answer to decide when to suggest escalating.